**Prerequisites for async tools**

Async tools on the Claude API, which let an application answer a slow tool call immediately and send the tool's result when it's ready, have a short list of requirements. The model must be one that supports async tools. The application must have a tool loop of its own, meaning its own code that receives Claude's tool calls and sends back results. If the requests go through the SDK or the CLI, the latest version is required.